**One of our regions reports `suspended` for the encryption key. I thought that meant our key flunked validation. Is that what happened?**

That describes a different status. When validation retries end before a key passes, the region shows `failed`. In Google-managed project data controls (Claude API beta, for Claude on Google Cloud's Agent Platform), `suspended` means that Anthropic has withdrawn or paused its approval of customer-managed keys for this Google Cloud project.

As a result, the region does not apply the `cmek` control, which is the customer-managed encryption key setting. A `suspended` entry contains `type: "suspended"` and `effective_external_key_id`, which is a string or `null`. You can see it in the `cmek.status` map returned by `GET /v1/organizations/providers/google/projects/{project_number}/data_controls`.